`rbac_group_id` is the team dimension of the Claude API's beta Get Cost By Dimension report (`GET /v1/organizations/analytics/cost`). Grouping by it returns each RBAC group as a tagged `rbac_group_...` ID, the same spelling the activity resources use, and the ID round-trips as an `rbac_group_ids[]` filter value. A null value marks the single unassigned row, covering users in no group on that UTC day. A user in several groups contributes their full usage to each group's row, so rows overlap and can sum to more than the organization total. The same query without `group_by[]` gives the true total.